**Glossary for the customer-inquiry-intake skill (Claude for Manufacturing plugin)**

**RFQ.** A request for quotation, which the skill sums up as a customer asking "what would this cost, and when could I have it?" Make-to-order manufacturing has no standard format for one.

**Extraction.** The estimator's invariable first job: getting specs, quantities, dates and terms into a consistent shape and finding the gaps. The skill says this mechanical, high-volume work currently falls to the most expensive person in the department.

**Field source.** The file and page cited for each extracted value. Without it, the skill argues, an estimator re-derives every number.

**Price breaks.** Quantity levels that, like a quantity range, are never averaged. Unit price drops with volume because setup amortizes across quantity.

**Registers.** Two lists kept apart, one for what was never stated and one for what was stated two different ways.

**Hard disqualifier.** A result of the manufacturability check, which compares the request with what the plant can build before the customer is asked anything. It stops the sequence. Otherwise, questions are drafted as a sendable email rather than a checklist.

**`geometry_inputs`.** A per-line list of the files or statements describing a part's shape, each with name, type, revision and source.

**`geometry_path`.** One of five values per line. `C2` means a drawing and is the normal case. `C1` means a STEP or 3D file without a drawing; it is imported and read, nothing is generated, and STEP import is unverified. `B` means a drawing plus a different prior part's model named as the starting point, adapted and saved as new, and it is `C2` without that model. `A` means written specifications only, yielding a ROM (rough order-of-magnitude figure) at most, never a firm quote. `none` means a repeat part's number alone, priced from its routing after Gate 3 or raised as a question.